A subscriber hoping to fund Claude Code sessions, pay for extra usage in the Claude apps, or raise usage limits in Claude or Claude Code can't do so with the monthly API credits from a Max, Ultra, or Team plan. Work that runs on a cloud platform falls outside those credits too, and accessing that platform with the Claude Console makes no difference.